An automated job that calls Claude cannot connect to a server it now needs, and the build engineer on duty is tempted to loosen the network filtering to get it passing. In the anthropics/claude-agent-sdk-python repository, the file that governs this is `.github/egress-firewall.yaml`, the network allow list. It names the hosts that GitHub Actions jobs calling Claude may reach, besides any that GitHub's firewall allows by default.

The repository's CLAUDE.md file says to keep this setting in the allow list:

```yaml
mode: enforce
```

`mode: enforce` is what makes the firewall block the rest, meaning hosts that are neither listed in the file nor allowed by GitHub's defaults. The engineer therefore adds the missing host and leaves the mode alone. CLAUDE.md says to follow the header of `.github/egress-firewall.yaml` when adding a host, so she reads that header before editing.